`network-quality-change` is the Zoom Video SDK for Web event that reports connection quality in real time. Its payload has a `type`, either 'uplink' or 'downlink', and a `level` on a scale from 0 to 5, where 5 is best. The example in the Zoom plugin's video-sdk reference logs a poor-quality warning whenever the level is below 2.

```javascript
client.on('network-quality-change', (payload) => {
  // payload.type = 'uplink' or 'downlink'
  // payload.level = 0-5 (5 is best)

  if (payload.level < 2) {
    console.warn(`Poor ${payload.type} network quality: ${payload.level}`);
  }
});
```